A task that can open a Cowork project's added files but not its connected folders may have been moved into the project after it began. That is how moved tasks work when an organization deploys Claude Desktop with its own model provider. Taking the task back out of the project doesn't revoke anything, since it retains its access to those files.